Dividing sampled error traces by differently sampled success data gives a distorted ratio, since failures are often captured at a higher sampling rate than successes and some log indexes are sampled as well as traces. Likewise, one probe location reporting a failed synthetic check does not yet establish a service fault; the probe stays the suspect until another location or a signal from real users confirms the failure. Anthropic's claude-tag-oncall plugin lists both cautions in the "Is it real?" checklist of its `incident-investigate` skill.